**`POST /v1/compliance/review/cases/{id}/respond`**

This route of the Safety Cases API submits a response to a Safety Case on Claude Models on Google Cloud (Anthropic managed). Responding closes the case. The caller must hold the IAM permission `complianceReviewCases.update`, which `roles/claude.admin` includes and `roles/claude.user` and `roles/claude.viewer` do not. Google Cloud records the route in Admin Activity audit logs, unlike the compliance read routes, which it records in Data Access logs.